**How do I verify the namespace is clean after deleting the Secrets of a Claude Enterprise MCP tunnel on Kubernetes?**

List the pods and Secrets together:

```bash
kubectl -n mcp-tunnel get pods,secrets
```

A clean result contains nothing from this install. The one exception is Argo CD, where renewal pods can stay behind.

If you see a failed setup Job or pods belonging to it, remove the Job and its objects. This command targets Jobs, service accounts, roles, role bindings, and network policies named `mcp-tunnel-setup`:

```bash
kubectl delete job,sa,role,rolebinding,netpol -n mcp-tunnel \
  --field-selector metadata.name=mcp-tunnel-setup
```

Both commands assume the install name `mcp-tunnel`; an install with another name uses that name in its place.